Server-side fallback charges by the attempt, where an attempt is one model's run at the request. The feature is in beta on the Claude Messages API and reruns a refused request on another model. Every attempt is billed at the prices of the model that ran it. The response's `usage.iterations` array names the model for each one, as in this shortened excerpt, where `FALLBACK_MODEL_ID` stands for the fallback model's ID:

```json
"iterations": [
  { "type": "message", "model": "claude-opus-5-5", "input_tokens": 535, "output_tokens": 0 },
  { "type": "fallback_message", "model": "FALLBACK_MODEL_ID", "input_tokens": 412, "output_tokens": 264 }
]
```